**Q: Claude Enterprise. Custom role with User Management. Can it promote someone to Admin or demote an Owner?**

No. Admin permissions on a custom role can't grant or revoke the built-in Owner, Admin, or Primary Owner roles. User Management set to "Can manage" does let the member invite people, change member roles, remove members, and manage pending invitations, but those three built-in roles sit outside its reach. Managing Owners and Admins remains available only to Owners and Primary Owners, and only Owners can manage other Owners. If your delegated administrator needs a colleague promoted to Admin, or an Owner's role removed, that change has to be made by an Owner or Primary Owner.